**When Claude wants a tool in my MCP-based app, does Claude contact the MCP server itself?**

In this flow, Claude makes the decision and your application carries it out. Having received the user's query and the available tools, Claude decides that it needs a tool to answer and specifies which one. Your application's server then asks its Model Context Protocol (MCP) client, the bridge to MCP servers, to run the tool Claude named. The MCP client does so by sending a `CallToolRequest`, the message that asks an MCP server to run a specific tool with given arguments. So the path runs from Claude to your server, then to the MCP client, then to the MCP server.